**Q: Coming from infrastructure-as-code, I expect to declare everything. Can `ant apply` also upload our reference PDFs and start sessions?**

No. Anthropic's `ant apply` covers these Claude Managed Agents resources: agents, environments, skills, memory stores, vaults (the container only) and deployments. Uploaded files, sessions and credentials are outside its scope, and each has its own route:

- **Files:** `ant files upload`, whose `--file` flag takes a bare path.
- **Credentials:** `ant beta:vaults:credentials create` or an SDK.
- **Sessions:** your application through an SDK, or the CLI, using the agent and environment IDs that `ant apply` recorded in `claude-lock.json`:

```sh
ant beta:sessions create --agent "$AGENT_ID" --environment-id "$ENV_ID" --title "Task"
```